**Q: An admin tuned several Claude Tag settings for a channel by hand. If I now send Set Up Slack Channel with just one setting, do I wipe their work?**

You don't. When the channel is already set up, Set Up Slack Channel applies the settings that your request contains and leaves every other setting as it was. The one setting that you send does get applied, so the admin's value for that particular setting changes if yours differs.

The response is the channel with status `200`. A brand-new setup returns `200` as well, so the status code alone won't tell you which case occurred.

The request still needs Slack's own workspace ID and channel ID. It belongs to the Claude Tag API, in beta for Claude Enterprise organizations only.